**Q: Is there a latency view split by Claude app for directory connectors?**

There is. For a published remote MCP server, the developer portal at claude.ai/directory/manage has a Usage by product table. It groups calls by the Claude product they came from, for example claude.ai, Claude Desktop, Claude Code, and Cowork, and lists 7-day calls, error rate, and latency at p50, p95, and p99 for each.

Only a fixed set of Claude surfaces appears, and Anthropic's own internal monitoring traffic is excluded. Metrics are in beta, refresh daily with up to 24 hours of lag, and omit any product row with fewer than 50 calls. Latency is measured at Anthropic's HTTP connector proxy, so there's no latency data if users reach you only over the legacy WebSocket transport.